**Q: How big was the team behind CircleCI's Chunk, and how long did it take them?**

Eight CircleCI engineers built Chunk, the company's autonomous agent for resolving CI/CD maintenance issues with Claude. That team of 8 had working prototypes in days and moved to production-ready capabilities in weeks. They built on the Claude Agent SDK, a collection of tools for building agents on top of Claude Code, whose clean and well-documented interface was the deciding factor when CircleCI chose Claude. Anthropic's CircleCI case study gives these timelines as "days" and "weeks" without exact counts.